**Minimal curl for listing org members?**

*Just a shell script, no SDK. I have an `sk-ant-admin` key. What headers go on each request?*

Two: the credential and `anthropic-version`. Every curl request to Anthropic's Admin API needs the version header, for example `2026-10-21`:

```bash
curl https://api.anthropic.com/v1/organizations/users \
  -H "x-api-key: $ANTHROPIC_API_KEY" \
  -H "anthropic-version: 2026-10-21"
```

An Admin API key works in either `x-api-key` or `authorization: Bearer`; an `org:admin` OAuth token goes in `authorization: Bearer`. The version header is required with both kinds of credential. Its value also shapes some responses: on `2026-10-21`, for instance, API key objects return `scope` in place of `workspace_id`, so check which version your script's parsing expects.